**`claudeMdExcludes` pattern syntax in Claude Code**

`claudeMdExcludes` entries are glob patterns that Claude Code matches against absolute file paths in order to skip CLAUDE.md files. Because the match is against the absolute path, a relative-style pattern should begin with `**/` so it matches anywhere in the tree.

```json
{
  "claudeMdExcludes": [
    "**/packages/web/**"
  ]
}
```

With this configuration, every CLAUDE.md and rules file under the `web` package is skipped. The root CLAUDE.md and the files of the other packages load as usual.